Two questions point to the right MCP feature on Claude Platform. Should Claude call the tools of a remote MCP server while you avoid operating an MCP client? The MCP connector does that. Is the server located in your private network, to be reached over a connection that goes outbound only and leaves inbound ports closed? That case is served by MCP tunnels.